# Test plan: interpreting `programs` in a C# or Go service

This plan covers a service that retrieves a Claude Platform user profile (the record for one end customer) and decides which Anthropic programs to show as applying. The JSON field is `programs`, with one key per program, such as `cyber` and `efs` (Enterprise Frontier Safeguards). The C# and Go SDKs expose these as `Programs`, `Cyber` and `Efs`.

| Case | Value of `cyber` | Expected result |
|---|---|---|
| 1 | object, `status` is `active` | Applies |
| 2 | object, `status` is `pending` | Doesn't apply |
| 3 | object, `status` is `rejected` | Doesn't apply |
| 4 | `null` | No status reported |

**Case 5: key presence.** Every user profile includes every key. A fixture with this fragment must show only `efs` as applying:

```json
{
  "programs": {
    "cyber": null,
    "efs": {"status": "active"}
  }
}
```

**Case 6: all values `null`.** This is the result when Anthropic hasn't enabled programs for our organization. Display "no status", not "rejected".

**Case 7: no linked flag.** Whether the customer linked the profile in Anthropic's Verification Portal isn't a field on the profile. Anthropic sends no notice of it either, and the portal doesn't redirect to our product. Fail any code that waits for such a signal, and verify that our interface tells the customer to come back when done.

**Case 8: zero data retention (ZDR).** For an end customer who applied for ZDR, the service must confirm that the data retention exemption is `active` before giving it. An application alone must not pass the check.